`individual-recording-change` is the Zoom Video SDK for Web event tied to consent: when individual recording is enabled, participants must consent to it. The payload carries `state` and `userId`. According to the Zoom plugin's recording guide, 'Ask' means the host is asking you to accept individual recording, while 'Accept' and 'Decline' report a user's answer.

```javascript
client.on('individual-recording-change', (payload) => {
  const { state, userId } = payload;
  
  switch (state) {
    case 'Ask':
      showRecordingConsentDialog();
      break;
    case 'Accept':
      console.log('User', userId, 'accepted recording');
      break;
    case 'Decline':
      console.log('User', userId, 'declined recording');
      break;
  }
});
```